**We just switched scanning on. Will our existing plugins stop working?**

*Our Claude Enterprise org has a lot of skills and plugins people rely on daily. I assumed enabling security scanning sweeps the whole lot and locks them until they're cleared.*

No sweep happens. Turning on skill and plugin security scanning leaves alone the versions your organization already has: they aren't scanned, and members can go on using them. Each one stays that way until an upload, an edit, or a repository sync replaces it, and the replacement version is what gets scanned.

So nothing is interrupted when you flip the switch, but you also shouldn't treat the existing versions as checked, since the scan hasn't looked at them.